About 90 seconds is the time Anthropic reported, on June 5, 2026, for one of its sellers to get a 360-degree view of an account drawn from connected tools such as Salesforce, Gong and BigQuery. The skill that does this is `/customer-context`. For at-risk deals, forecasting guidance and progression recommendations, sellers use a second skill, `/pipeline-management`. Together the pair anchors the internal sales team plugin that Jared Sires ships with Claude Cowork.